**Q: I thought `/code-review` in Claude Code also pointed out duplicated or inefficient code. Isn't cleanup part of its job?**

A: On most models, no longer. Claude Code 2.1.328 changed `/code-review` on most models to report only bugs and CLAUDE.md violations. For reuse, simplification and efficiency cleanups, run `/simplify` instead.

The release also changed how a review reads. On most models, each finding is marked Important, Pre-existing or Nit. Each summary ends with a suggested fix. When a review comes back clean, its list reads "Code review found no issues."